**I've always pictured subagents as forks of the parent, inheriting its chat and its toolbox. Is that how Claude Managed Agents (beta) does it?**

That picture is wrong for multiagent sessions. Each agent runs in its own thread, a context-isolated event stream with a separate conversation history and with the tools from that agent's own config. The container and filesystem are what the threads have in common.

A subagent therefore doesn't see the coordinator's conversation and doesn't get the coordinator's tools. Say the coordinator worked out a naming convention and wants a subagent to rename files accordingly. The convention has to reach the subagent in one of two ways: spelled out in the delegated message, or written to a file on disk that the subagent can read.